**`sandbox` settings in the console's Claude Code JSON**

`sandbox.filesystem.denyRead`, `sandbox.filesystem.denyWrite`, and `sandbox.network.deniedDomains` apply as lists from the JSON on the Enterprise Admin Console's **Claude Code** page. `sandbox.allowUnsandboxedCommands` and `sandbox.autoAllowBashIfSandboxed` apply when they're `false`. All five take effect only while the sandbox is on, and the JSON can't turn it on. **Allowed egress hosts** on the **Capabilities** page, the computer's managed settings, or a developer's own settings can.

```json
{
  "sandbox": {
    "allowUnsandboxedCommands": false,
    "autoAllowBashIfSandboxed": false
  }
}
```